**I copied the research agent module from the Claude Cookbook. What's the shortest way to ask it one question?**

Import `send_query` from the packaged Python module and await it. This is how the Claude Cookbook recipe "The one-liner research agent" (published September 12, 2025, built on the Claude Agent SDK) asks an independent question:

```python
from research_agent.agent import send_query

result = await send_query("What is the Claude Code SDK? Only do one websearch and be concise")
```

You don't write any display or reset logic. The module shows the agent's activity while it runs, resets the context for a new conversation, and renders the result. Use this form when earlier conversation context doesn't matter. Note that `send_query()` belongs to the cookbook's `research_agent/agent.py` module, so that file has to be importable from your script.